**Case Walkthrough: From Single-Cell Data to a Hypothesis with Biomni**

Single-cell analysis illustrates how the capabilities of Biomni, a Claude-based biomedical research agent, fit together. The descriptions come from Anthropic's case study on Biomni, which does not state the Claude version involved.

**The input.** Biomni automates joint analysis of two kinds of large-scale data: scRNA-seq (single-cell RNA sequencing) and scATAC-seq (single-cell chromatin accessibility). Its multi-modal processing extends further, handling genomics, proteomics, imaging and clinical data simultaneously.

**The plan.** No fixed template governs the analysis. Through dynamic workflow composition, the agent builds a step-by-step plan on the fly that fits the particular input and is biologically meaningful.

**The model's contribution.** The Biomni team picked Claude on three grounds: deep understanding of biology, a 200,000-token context window (the amount of text the model can take in at once), and scientific reasoning. That reasoning covers synthesizing findings across disciplines, generating testable hypotheses, and spotting patterns that human researchers might miss. On the biology point, Huang of the Biomni team said that with identical tasks run across different models, "Claude showed superior understanding of biological concepts," and that it "clearly has extensive biological knowledge embedded in its training."

**The output.** The joint analysis is meant to generate novel hypotheses, and the agent's cross-domain synthesis serves the same end by linking disparate research areas. Biomni can also design detailed experimental protocols.

**A reported outcome.** One team discovered novel transcription factors that regulate skeletal lineages. The case study says that this finding emerged from Biomni's comprehensive analysis of massive single-cell datasets.